Adjusting a request parameter between turns of a Claude API conversation does not edit that conversation, so long as the parameter lies outside `system`, `tools` and `messages` (whether the current model can read a block is checked separately). Sending one turn as several messages is no edit either. Thinking blocks are left out of the content comparison too, with gaps and reorders caught by the separate contiguous-window chain rule. These exclusions define the prefix comparison of preserved thinking, used on Claude Fable 5.2, Claude Haiku 5.5 and other supporting models.